**Reply to a new colleague's questions about a Go prototype**

Hi Wen,

You sent three questions about the prototype that calls the Claude API from Go, so here are three answers.

You asked whether to paste your key into `main.go` to get going. Please don't hardcode it. For local work the Go SDK's preferred form is `anthropic.NewClient()` with nothing between the parentheses, which takes credentials from the environment. There is an explicit form, `anthropic.NewClient(option.WithAPIKey("your-api-key"))`, but keep it for the day a specific key has to be injected.

You also mentioned that your key isn't scoped to a single workspace. That situation is handled with a header, `anthropic-workspace-id`, whose value looks like `wrkspc_...`. Set it on the client through `option.WithHeader`. Putting it together, a first test could be this:

```go
client := anthropic.NewClient(option.WithHeader("anthropic-workspace-id", "wrkspc_..."))

response, err := client.Messages.New(context.Background(), anthropic.MessageNewParams{
    Model:     "claude-opus-5-6",
    MaxTokens: 16000,
    Messages: []anthropic.MessageParam{
        anthropic.NewUserMessage(anthropic.NewTextBlock("Say hello to Wen.")),
    },
})
if err != nil {
    log.Fatal(err)
}
```

I copied the model id and the `MaxTokens` value of 16000 from the SDK's basic example, along with its habit of stopping on `err` before touching `response`. Keep that check in place, even in a prototype.

Your last question was about giving Claude tools. The Go SDK supports tool use through `BetaToolRunner`. It is a beta feature, so note that in your plan. The Agent SDK you heard about is not yet available for Go, which leaves the Claude API and `BetaToolRunner` as the pieces to build on in this language.

Send me the branch once the greeting comes back.